A single word, `STOP`, is the signal that tells the weekday Slack-briefing agent in Anthropic's daily-brief quickstart to cease running. Until one particular line of its preferences says that word, the agent is instructed to keep going. A user can change the line in the Console or with `scripts/seed-preferences.sh`, and the following run obeys the edit. The line in question sits under the Stop condition heading of the example preferences file.